Picture an engineering group that follows reasoning models and wants one summary a week instead of everyone reading the same blogs. Claude Managed Agents has a quickstart for that need: give it the topic, and its agent scans software blogs and produces a what-changed brief each week. The template is Field monitor. Its console key is `field-monitor`, and the agent's `metadata` carries `template: field-monitor`.